Most developers on the Zoom REST API first need the meeting lifecycle: full create, read, update and delete (CRUD) operations with webhook integration, ranked as the most common task. In production, the most common issue is rate limiting. Underneath both lies API architecture, essential before making any call, which includes download URL authentication, ISO 8601 times in UTC vs local, Meeting ID vs UUID double-encoding, the `me` keyword rules, and base URLs with regional endpoints. This set of three most critical topics comes from the Zoom plugin's `build-zoom-rest-api-app` skill in `anthropics/knowledge-work-plugins`.